**Q: I handle operations for our brand. Can I really switch retailers on and off in Subtotal Link from inside Claude, or did I misread that?**

You read it correctly. With the Subtotal: For Brands plugin, you can enable or disable a retailer and control who sees it in Subtotal Link. The plugin also shows which retailers are currently enabled for your account, together with their Subtotal Link URLs, so you can check the present setup before changing it. Managing which retailers appear in Subtotal Link is one of the plugin's two headline purposes. The other is asking questions about the verified retail purchases that customers share with your brand.